**Signed deliveries stopped at the front door**

Priya runs the platform at a logistics firm where every internal service sits in an mTLS-only mesh. She wants an agent to react to incident alerts, but the incoming POSTs are refused before her code sees them.

The deliveries come from the Model Context Protocol (MCP) Events extension, defined in SEP-3415 (created 2026-10-05, status Final). Its webhooks are signed with HMAC, and application code checks that signature only after the request has been routed. The signature therefore cannot satisfy infrastructure that authenticates first: an mTLS-only mesh, an API gateway demanding `Authorization: Bearer`, or a cloud endpoint requiring a platform-issued identity token.

Priya should point the callback URL at a forward proxy under her company's control. The proxy presents a public endpoint to the MCP server, terminates HMAC, and re-authenticates to downstream services with whatever mechanism the internal network requires.